Create Workspace (`POST /v1/organizations/workspaces`) is the Claude API endpoint that makes a new Workspace. This curl call sends a JSON body to `api.anthropic.com`, authenticates with an API key as a bearer token, and sets `anthropic-version` to `2026-10-21`. Only `name` is required in the body, and `external_key_id` requires customer-managed encryption keys (CMEK) to be enabled for the organization.

```bash
curl https://api.anthropic.com/v1/organizations/workspaces \
    -H 'Content-Type: application/json' \
    -H 'anthropic-version: 2026-10-21' \
    -H "Authorization: Bearer $ANTHROPIC_API_KEY" \
    -d '{
          "name": "Workspace Name",
          "display_color": "#6C5BB9",
          "external_key_id": "ekey_01SDCCSbTxrXDpWc1phhtcfK",
          "tags": {
            "env": "prod",
            "team": "platform"
          },
          "user_profile_id": "uprof_01SDCCSbTxrXDpWc1phhtcfK"
        }'
```